At a car rental counter, a kiosk assistant on Claude Opus 5 works from a very long system prompt covering fuel rules, vehicle classes and return locations. Travelers in a hurry get more text than they want.

Claude Opus 5's default responses run longer than prior Opus models', and an explicit prompt instruction controls that. In a long system prompt the pattern has two parts. The first is a short instruction:

```text
Keep responses focused, brief, and concise. Keep disclaimers and caveats short, and spend most of the response on the main answer. When asked to explain something, give a high-level summary unless an in-depth explanation is specifically requested.
```

The second is a brief reminder placed near the end of the prompt:

```text
<tone_preference>
Keep outputs reasonably concise.
</tone_preference>
```

The kiosk developer includes both, with the reminder following the rental policy material.